**What can a local MCP server in Claude Desktop reach?**

The limit matches the user's own: anything the person can't access is out of the server's reach too, because it runs locally under that person's permissions. On the question of sending data elsewhere, nothing is transmitted except where the author explicitly designed it to transmit. These properties describe desktop extensions, the MCPB-packaged local MCP servers installed in the Claude desktop app.